Bucket ownership in Enterprise Frontier Safeguards (EFS) can sit with the customer. When a platform, meaning a business that sends its customers' traffic to Claude, serves a customer under EFS, that customer can hold a bucket of their own. Two storage services are named for it: Amazon S3 and Google Cloud Storage. Holding a key as well is the customer's option, so a customer can bring the bucket with a key of their own or without one.